`betas:` is the argument passed when a Message Batch uses beta features in the Claude API Ruby SDK. It goes beside `requests:`, at the top level of the call, and not inside a request's `params`. The call is made on `client.beta.messages.batches` in place of the regular `client.messages.batches`.

```ruby
batch = client.beta.messages.batches.create(
  betas: betas,      # the beta features this batch uses
  requests: requests # custom_id/params hashes
)
```